Financial Advisors is a plugin listed on the Claude marketplace at claude.com/marketplace/plugins/financial-advisors. Its listing describes what it does in one line: "Prep for client meetings, handle follow-up, and pull briefs together from the tools you already use." The plugin therefore covers work before a client meeting, work after it, and the assembly of briefs. It works with two products, Claude and Claude Code.